A consultant writing setup notes for a client's recruiting team needs the exact names of the operations available for their recorded interviews. The team uses MeetGeek.ai, an AI-powered meeting assistant, and is considering the MeetGeek MCP Server from the Claude marketplace. The listing names eight tools:

- `meetings`
- `meetingDetails`
- `transcript`
- `highlights`
- `summary`
- `insights`
- `teamMeetings`
- `uploadRecording`

He copies the spelling carefully: `transcript` and `summary` are singular, while `meetingDetails`, `teamMeetings` and `uploadRecording` join two words with a capital letter in the middle. The names echo the features the listing says the server exposes, such as meeting management, detailed metadata, full transcripts, summaries, highlights, insights, team-level views and recording uploads.